One cause of the worker log message `something already exists at the memory store's path` is concurrency: in self-hosted Claude Managed Agents (beta), another session on the same filesystem is already using that memory store's path. The two sessions conflict over it. Do not delete the directory while the other session's worker is using it. To run both sessions at once, isolate the sessions that share the store.